A developer building a weekly report for a bakery chain gets replies that mix explanation with Python, and his script keeps guessing wrongly where the program begins.

The Claude Cookbook recipe "Using Haiku as a sub-agent" (March 13, 2024) removes the guessing by agreeing on a marker in advance. Its prompt to Claude Opus 5.5 (`claude-opus-5-5`), sent through the Claude API with the Python SDK, includes this instruction:

```text
Also, please generate Python code using the matplotlib library to accompany your response. Enclose the code within <code> tags.
```

The script then searches the returned text for the opening and closing tags:

```python
start_tag = "<code>"
end_tag = "</code>"
start_index = response.find(start_tag)
end_index = response.find(end_tag)
```

Whatever lies between the two tags is treated as code, and the text before the opening tag is kept as prose. The split works only if both tags appear in the response.